"If I change this file, won't the next code generation run wipe out my work?" A freelance Ruby consultant asks this after tracing a bug into a machine-produced file of the `anthropic` gem, the official Ruby SDK for the Claude API.

CLAUDE.md, the contributor guide of anthropics/anthropic-sdk-ruby, says that generated files are safe to edit. New generator output does not overwrite custom changes. It is git-merged with them, so a hand edit and later generated code are combined like any two lines of work in git. When both change the same place, the collision is just a merge conflict.

The guide's advice is therefore to fix things where they live. It adds a preference the consultant should weigh first: wherever possible, a fix belongs upstream, in the OpenAPI spec or the generator, before custom code is written.